A holding company has two linked Claude Enterprise organizations, one for its payments unit and one for its ticketing unit. A developer wrote a tool that reports how Claude Code is configured, and it only ever shows the payments side.

The tool uses the Claude Code Managed Settings API, which is in beta. It governs whether Claude Code managed settings apply organization-wide or by group, the group order, each group's settings, and the default settings for everyone else. On an Enterprise Admin API key, `read:claude_code_managed_settings` reads these and `write:claude_code_managed_settings` changes them.

Both scopes act only on the organization in which the key was created, and this key was created in payments. Covering the ticketing unit takes a key created in that organization, with the scope selected by the primary owner.